**Token and registration URLs for a tunneled authorization server**

*Claude Enterprise MCP tunnel, route named `auth` pointing at our SSO. What goes in Token endpoint and Registration endpoint under Tunnel OAuth configuration?*

Claude calls both endpoints, so use `https://` URLs on the tunnel hostname of the authorization server's route, which is the route name plus your tunnel domain. With a tunnel domain of `abc123.tunnel.anthropic.com`, the entries look like this:

- **Token endpoint:** `https://auth.abc123.tunnel.anthropic.com/oauth/token`
- **Registration endpoint (optional):** `https://auth.abc123.tunnel.anthropic.com/oauth/register`

Whether you fill in the second field depends on your client type. Dynamic client registration requires it. If you registered your own OAuth client with the authorization server, the registration field has to stay empty.